Device selection, session controls and video display make up the interface of the Zoom plugin's GTK demo for the Zoom Video SDK on Linux. Camera, microphone and speaker each get a `Gtk::ComboBoxText`. Joining and leaving are handled by `Gtk::Button` widgets reading "Join Session" and "Leave Session". Self video and remote video each appear in a `Gtk::DrawingArea` where SDL is embedded, for example `m_selfVideoArea = Gtk::make_managed<Gtk::DrawingArea>();`. Every one of these widgets is created through `Gtk::make_managed` in the constructor of a `Gtk::Window` subclass called `MainWindow`.